More rigorous testing of every change before it reached clients went together with faster progress for teams in Asset & Wealth Management at JPMorganChase. That was Anthropic's account on November 9, 2026, in an article about the firm's broader rollout of Claude. The tool that had by then joined those teams' engineering workflow was Claude Code.